**Our Claude Tag channel doesn't store `enabled` at all. How do I see from Terraform whether Claude is actually active there?**

Query the `anthropic_beta_claude_tag_slack_channel` data source with this argument, then read `settings.enabled`:

```hcl
include_inherited = true
```

With that argument, the data source returns the settings that apply after inheritance instead of the ones stored on the channel. That matters in your case, because a channel with no stored value inherits the setting, and Claude is on when no settings level sets `enabled`. The check is useful before a removal, which fails with `slack_channel_enabled` while Claude is on unless a restricted compliance configuration applies. The Claude Tag API is a beta for Claude Enterprise organizations only.